# Migration Note: Moving Prompts into the Message Batches API (Anthropic Rust SDK)

A Rust program that adopts the Claude API's Message Batches API changes how it builds requests and how it identifies answers. A Message Batch is a group of requests that are submitted together and whose results are collected later.

**The parameter type changes.** Developers who know `MessageCreateParams` often try to reuse it. A request inside a batch takes `BatchCreateRequestParams` instead, which is found in `anthropic::types::messages::batches`.

**Each entry is built in two layers.** The inner builder holds the model, the messages and the token limit. The outer builder, `BatchCreateRequest`, wraps those parameters and attaches a `custom_id`, a label that the program chooses.

**The prompts are submitted in one call.** An array of `(id, prompt)` pairs can be mapped into entries and handed to `create`. Here `client` is an SDK client that has already been constructed:

```rust
use anthropic::types::messages::batches::{BatchCreateRequest, BatchCreateRequestParams};

let requests = [("request-1", "Summarize Hamlet"), ("request-2", "Summarize Macbeth")].map(|(id, prompt)| {
    let params = BatchCreateRequestParams::builder()
        .model("claude-opus-5-6")
        .messages([MessageParam::user(prompt)])
        .max_tokens(16000)
        .build();
    BatchCreateRequest::builder().custom_id(id).params(params).build()
});
let batch = client.messages().batches().create(requests).await?;
```

**Position no longer identifies an answer.** Batch results arrive in any order, so the Macbeth summary may be read before the Hamlet summary even though it was second in the array. Every result line carries the label of its request as `line.custom_id`. Code that stores the summaries should look at that field, filing the line marked `request-2` under Macbeth wherever it appears among the results.